# Three Python calls compared: create, list and retrieve for Claude Tag Bundle credentials

A Claude Tag Bundle can store credentials that let Claude call outside services from Slack. The Claude Tag API, in beta for Claude Enterprise organizations only, manages them. Its Python SDK calls differ mainly in which ID they take positionally.

| Call | Positional argument | Keyword arguments in the examples below |
| --- | --- | --- |
| `create` | Bundle ID (`capp_`) | `display_name`, `allowed_hosts`, `auth` |
| `list` | Bundle ID (`capp_`) | None |
| `retrieve` | Credential ID (`apc_`) | `bundle_id` |

```python
import os
import anthropic

client = anthropic.Anthropic()
bundle = "capp_011CZkZjLP1cWxj5EtMmdgbq"
secret = os.environ["BILLING_API_KEY"]

created = client.beta.organization.claude_tag.bundles.credentials.create(
    bundle,
    display_name="Billing API",
    allowed_hosts=["billing.example.com"],
    auth={
        "type": "bearer",
        "headers": [{"name": "Authorization", "value": f"Bearer {secret}"}],
    },
)

for credential in client.beta.organization.claude_tag.bundles.credentials.list(bundle):
    print(credential.id, credential.display_name)

one = client.beta.organization.claude_tag.bundles.credentials.retrieve(
    created.id,
    bundle_id=bundle,
)
print(one.display_name)
```

**`create`** supplies what a new credential is made of: a name, the hosts of the service, and an `auth` object that carries the secret. The `apc_` ID first appears in the `id` of its response. Because the call above sends no path prefixes, the response shows `path_prefixes` as an empty list and the credential applies to all paths on the host. Claude can use it with every HTTP method.

**`list`** answers the question of what a Bundle holds. Results are paginated with the newest credential first, and the `for` loop requests further pages when it needs them. Credentials that someone added outside the API, for instance in claude.ai, appear alongside those that code created. This is also the call to make when an `apc_` ID was never saved.

**`retrieve`** reads a single credential. Here the order flips: the credential's ID is positional and the Bundle's ID moves to the `bundle_id` keyword.